**Q: Our codebase has years of neglected security problems, and developers treat reviews as box-ticking. Can Claude Code help with either?**

Anthropic's guide "Scaling agentic coding across your organization" suggests a practice for each. For the backlog, it recommends security debt tracking: using Claude Code to identify and catalog technical security debt, such as outdated dependencies, deprecated security practices, or missing security controls, and to prioritize remediation efforts. For the review culture, it recommends collaborative security education, in which Claude Code explains security issues in developer-friendly terms. The guide says this turns each security review into "a learning opportunity rather than just a compliance checkpoint."